# Timeline: Assembled and Claude, in Stages

Assembled builds Assembled Assist, a Claude-powered AI agent and copilot for support teams. Anthropic's case study of the company gives no calendar dates for these stages and does not fix the order of the two middle ones.

**Before Assembled.** The founders built support systems at Stripe and saw firsthand how hard it is to deliver personalized, high-quality service at scale. Co-founder John Wang remembered Patrick and John Collison hosting people at their apartment in Stripe's early days to work support tickets on rotation.

**Early internal use.** Claude helped train Assembled's sales team on the product, and the team consulted the Claude Slack bot for product answers during sales calls. According to Wang, the results led to a monthly LLM budget for every employee. Any AI model is allowed, though he said many prefer Claude "for its natural, empathetic interactions."

**The competitor outage.** Assembled switched to Claude in 20 minutes. Wang said that moving all LLM workflows over in real time carried the company through five to six hours of outage with no disruption to its customers.

**At the time of the case study.** Features were in development to help companies deploy the right resource at the right time, with Claude 3.5 Sonnet assigned to complex reasoning tasks and Claude 3 Haiku to high-speed operations. The platform analyzes the skills that each type of issue demands and routes cases automatically to an AI agent or a human with specific expertise.

**Stated direction.** Wang said Assembled was working on using LLMs to take language barriers out of global support delivery. The company aims to turn customer support from a cost center into a strategic advantage.